Lighthouse is the clinical data abstraction platform built by Carta Healthcare, a clinical data management company. Clinical data abstraction means turning patient records into data that is ready for a clinical registry, a job done by trained people called abstractors. As Anthropic described it in April 2026, Lighthouse uses Claude to reason across clinical documentation the way a trained abstractor would.